# Questions developers ask about Rust streams from the Claude API

**What does reading events look like in the Claude API Rust SDK?**

A stream is a sequence of events, and `try_next()` fetches them one at a time:

```rust
let mut stream = client.messages().create_stream(params).accumulate().await?;
while let Some(event) = stream.try_next().await? {
    if let Some(text) = event.text_delta() {
        print!("{text}");
    }
}
```

The `while let Some(event)` pattern keeps going until the events run out, and `?` passes an error up to the caller.

**Must every streaming program contain that loop?**

No. A program that wants nothing but the complete message can leave the loop out. It creates the accumulating stream as in the first line above and then calls `final_message()` on it right away:

```rust
let message = stream.final_message().await?;
```

The loop is for programs that act on events while the response is still being written.

**If something goes wrong halfway, does the SDK try again?**

It does not. After a stream has started, the Rust SDK performs no retry. An application that wants another attempt writes that logic itself, and a program that has been printing text has to account for the part that the user already saw.

**How does a mid-stream API error appear in Rust?**

An API error that happens in the middle of a stream is reported as `anthropic::StreamError::Event`. It has a `kind()` method, which error-handling code can call when it logs the failure or decides what to do next.